**Python snippet for saving a session's first output file to disk?**

Using the Anthropic Python SDK with Claude Managed Agents (beta). Unsure whether to call `client.files` or `client.beta.files`.

**Answer:** You use both. List through the `beta` namespace, because filtering by `scope_id` (here, the session ID) requires the `managed-agents-2026-04-01` header, passed explicitly in `betas`. Then download by file ID with `client.files.download`:

```python
files = client.beta.files.list(scope_id=session.id, betas=["managed-agents-2026-04-01"])

if files.data:
    client.files.download(files.data[0].id).write_to_file("/tmp/output.txt")
```

Here `client` is an `Anthropic` instance and `session` is your existing session. The `if` guards against an empty list, since files show up shortly after the agent finishes writing them.